Collecting activity events from a Claude Enterprise parent organization and each of its linked organizations takes one credential with one permission. The audit job needs no access to chats, files, or organization settings, so the other three Compliance API scopes stay unselected. Create a Compliance Access Key that covers the parent organization, which brings in events from the whole tenant, and give it only the Activity Feed scope, `read:compliance_activities`.